Backoff and a stopping limit govern resent uploads in the Claude Platform Plugins API. When you send Create a plugin or Create a version again while working out whether an earlier attempt was stored, wait with backoff between uploads. You choose the limit on how long to keep trying. Once you reach it, stop uploading and contact support with the `request_id`.